A release coordinator asks her coding agent to label a new hand-run test with three words so that she can find it later. She writes them in one sentence, separated by commas, and wonders in what form they will reach the test system.

In TestDino those labels are tags, and the testdino-manual-tests skill has a rule about their format. The skill is part of the TestDino plugin in the anthropics/claude-plugins-community GitHub repository, which connects AI coding agents to test data through the TestDino MCP server. It tells Claude to "send structured arrays for fields like tags when the MCP payload requires arrays."

The payload is the data sent with a tool call such as `create_manual_test_case`. Where it requires an array, her three labels go as three separate items in a list. The rule is conditional on that requirement, and tags are its example field.